**Service account `batch-runner`, namespace `jobs`, on EKS. What subject will Anthropic see?**

*Also, is `aud` a plain string?*

The subject is `system:serviceaccount:jobs:batch-runner`. An EKS projected service-account token, used for Claude API Workload Identity Federation, is a JWT whose `sub` follows the Kubernetes convention `system:serviceaccount:<namespace>:<service-account-name>`, so the namespace comes first. The `aud` claim is an array. The token also holds `iss`, `exp`, `iat`, `jti` and a `kubernetes.io` object with `namespace` and `serviceaccount` (`name`, `uid`). Here is the shape for `inference-worker` in namespace `inference`:

```json
{
  "iss": "https://oidc.eks.us-west-2.amazonaws.com/id/6FA42E7BFDE8549CB...",
  "sub": "system:serviceaccount:inference:inference-worker",
  "aud": ["https://api.anthropic.com"],
  "kubernetes.io": {
    "namespace": "inference",
    "serviceaccount": { "name": "inference-worker", "uid": "..." }
  },
  "exp": 1775524120,
  "iat": 1775523520,
  "jti": "..."
}
```